**Q: We disable thinking on Claude Sonnet 5.5 for our quick classification calls. I figured the same request would carry over to Claude Sonnet 5.6 unchanged. Wrong?**

Wrong, unfortunately. Thinking is always on in Claude Sonnet 5.6 (`claude-sonnet-5-6`), and on December 21, 2026 Anthropic named turning thinking off as one way that code written for Claude Sonnet 5.5 can break on the new model. The same warning listed a second example: code that edits a conversation's system prompt, tools, or earlier messages. Search your integration for both patterns. Anthropic's instruction was to work through the Claude Sonnet 5.6 migration checklist before you switch, so do that ahead of changing the model ID.